**On-call runbook: an agent has been paused and won't accept new sessions**

*Applies to self-hosted Claude Managed Agents servers where risk detection is on and Auto-pause is enabled.*

**What a pause does.** Auto-pause is a setting that someone turned on from the **Risk detection** page by clicking **More actions**, switching on **Auto-pause**, and confirming. A paused agent has all of its running sessions stopped and new sessions blocked. The sandboxes of all its sessions have ended as well.

**Step 1: Open the Risk detection page in the console.** If it displays **Check running**, a check is still under way and may need several minutes to end.

**Step 2: Locate the agent.** After a check, the page lists a row for each risk and agent, ordered with high risk first.

**Step 3: Read the details.** Select the risk and then one of the sessions. The console shows the finding, the evidence behind it, and a recommended fix.

**Step 4: Resume when ready.** An administrator opens the agent's page and clicks **Resume**. Two limits apply:

- The ended sandboxes do not come back on resume. Tell the agent's owners so that they don't expect them.
- The next check can pause the same agent again. Review the recommended fix from step 3 before resuming, because another pause would again stop running sessions and end their sandboxes.

**Handoff.** Record which risk and session you reviewed and whether the agent was resumed, so the next person on call can recognize a repeat pause.